Some government work does not require authorization under FedRAMP, the certification that applies to cloud services. For those uses, Anthropic points agencies to a product whose security features, by the company's account, are enterprise-level and satisfy many of the standards found in highly regulated industry. That product is Claude Enterprise, and Anthropic's recommendation covers only government uses where FedRAMP authorization is not a requirement.